**We keep hitting rate limits on Claude Fable 5.1. Would sending half the traffic to Claude Fable 5 double our room?**

It wouldn't, since Claude Fable 5.1 and Claude Fable 5 share one rate-limit pool. Claude Fable 5.2 is the model with separate capacity: it has its own rate limit, apart from the pool those two share. Traffic moved to `claude-fable-5-2` stops counting against your current pool.

The Mythos family, available to verified organizations only, pools differently. Claude Mythos 5.2, Claude Mythos 5.1 and Claude Mythos 5 all draw on a single combined limit, so splitting across Mythos versions adds nothing. Priority Tier isn't an option here either, because neither Claude Fable 5.2 nor Claude Fable 5.1 offers it.